Some 429 responses from the Claude API state how many seconds to pause before trying again, and some don't. A 429 caused by reaching the monthly spend cap always belongs to the second group. When a delay is given, the client should let it pass, because an earlier attempt might fail. The response header that holds this delay is `retry-after`.